What a wrong assumption would cost, stated in dollars, is written right beside the assumption when Claude reviews a drafted proposal for a business owner. Every bullet takes the shape `<assumption> — <what happens if it's wrong, in dollars>`. These bullets sit under the heading "Open assumptions", which the proposal-builder skill's output template in Anthropic's Small Business plugin places after the comparables (past jobs behind the price) and before the risk notes.